Workstreams is one of the sections included in every smart report, the Claude Enterprise analysis of how a team uses Claude. It shows what the group used Claude for most. Two measures appear side by side in this section: one ranks the uses by sessions, and the other ranks them by spend.